The admin dashboard of a university IT team caches the IDs of Claude roles and groups in a local table. Some rows now fail on every refresh with a 404, and the developer has been removing rows by guesswork until the errors stop.

The Claude Compliance API offers a more reliable way to sort this out. A 404 `not_found_error` from its organization, role, or group endpoints means the ID in the path matches no record readable through the API. The fix has two steps. First, verify the ID against the corresponding list endpoint: the role list for a `role_id`, the group list for a `group_id`, and List organizations for an `org_uuid`. Second, reconcile against recent organization, role, or group activities in the Compliance API's Activity Feed. Roles and groups can be deleted and organizations can be unlinked from the parent tree, so recent activities are the place to check.